**Exit code 1 and file views in Claude Code searches**

A search that finds nothing is not a failed command. When `egrep`, `fgrep`, `git grep` or `git diff` ends with exit code 1 for "no matches", Claude Code used to report a command failure; it stopped doing so as part of an effort against spurious tool errors. Under the same change, a `head` or `tail` view of a file counts toward the read-before-edit check. Both fixes shipped in Claude Code 2.1.144.